# Memo to the team: planning a Claude Mythos 5.2 evaluation

Several people have asked what it takes to try Claude Mythos 5.2, which has the same capabilities as Claude Fable 5.2. These are the points to settle before scheduling the work.

**Access comes first.** Anthropic offers Claude Mythos 5.2 only to organizations verified through one of its verification programs. The Cyber Verification Program is an example. We can apply to the program that covers our use case, or we can contact our account team.

**Platforms.** Once verified, an organization can call the model as `claude-mythos-5-2` on the Claude API, on Claude Models on Google Cloud (Anthropic managed), on Claude Models on Google Cloud (Google managed), and on Claude in Microsoft Foundry, where it runs on Anthropic infrastructure. Amazon Bedrock offers it too, addressed by an inference profile ID.

**Prices.** Claude Mythos 5.2 and Claude Fable 5.2 cost the same. In USD per million tokens:

- Base input: $8
- 5-minute cache writes: $10
- 1-hour cache writes: $16
- Cache reads: $0.20
- Output: $40

An evaluation that sends 2 million uncached input tokens and receives 500,000 output tokens costs $16 plus $20, or $36, on either model.

**Data retention.** Both models are Covered Models and both require 30-day data retention. Legacy zero data retention (Legacy ZDR) does not include them unless Anthropic expressly authorizes it. Choosing Claude Fable 5.2 over Claude Mythos 5.2 leaves this condition unchanged.